**Someone on the team built a personal plugin with a bad release. Can I roll it back for them via the API, or only remove it?**

Only remove it. The Claude Enterprise Plugins API lets you delete a member's plugin, but it returns `403` for a request that uploads to, changes the served version of, or sets the default for a member's plugin or personal marketplace. A rollback is a served-version change, so it is refused.

A `403` also appears when the key lacks the required scope; `DELETE` endpoints accept `write:plugins`. A `401` is a different problem: the `x-api-key` header is missing, or the key is not recognized.